**I saw a fast mode price for Claude Opus 5.6, so I assume I can send `speed: "fast"` to `claude-opus-5-6` on the Claude API. Anything to watch for?**

The assumption doesn't hold. Fast mode, which gives up to 2.5x higher output tokens per second at premium pricing, is not listed for Claude Opus 5.6 on the Claude API or on Microsoft Foundry. That model has it on two platforms only:

- Claude Models on Google Cloud (Anthropic managed), through the Messages API and Managed Agents
- Claude Models on Google Cloud (Google managed), through the Messages API

If you want to stay on the Claude API, fast mode through the Messages API is available there for Claude Opus 5.5, Claude Fable 5.2 and Claude Mythos 5.2, and is in research preview for Claude Opus 5.